**Why a file on disk is not enough**

A document that exists only on disk "has been neither seen nor checked," since the person reads the reply and every delimited block and outbound check lives there. Hence Claude for Manufacturing's supplier-quote-request skill shows its documents complete in the reply, apart from the bid comparison it saves as a page, and treats a Word or Excel copy as optional; `.txt` is ruled out. Two related rules apply: handoff records for other skills get saved and summarised, not dumped as raw YAML, and an approver's name comes from asking rather than from account details.